Every morning Kofi scrolls through a Slack channel where monitoring bots have posted duplicates, alerts that fire and clear repeatedly, and "recovered" notices. The one real problem is buried somewhere among them.

Alerts monitoring in Anthropic's claude-tag-oncall plugin is built for this. It is part of the `incident-investigate` skill and serves as the standing sorting layer for monitoring channels where other systems post alerts. Each kind of post gets different treatment. Real signal gets an investigation in its thread. Repeats, twins and storms fold into one thread. Flapping and stale alerts get flagged, but Claude never clears them. Recovery notices and feed chatter get silence.

For Kofi, the real problem carries an investigation under it, and clearing a flagged alert remains a job for him or a teammate.